A support desk product has three awkward jobs: summarizing a huge ticket export, checking a long list of orders in sequence, and fetching shipping details only when an order turns out to be late.

Each job matches a case where programmatic tool calling on the Claude API is particularly useful. The feature lets Claude call your tools from code in a code execution container.

- **Large data processing:** the code filters or aggregates the ticket export before it reaches Claude's context.
- **Multistep workflows:** the code calls the order tool serially or in a loop without sampling Claude between calls, which saves tokens and latency.
- **Conditional logic:** the code decides from an intermediate result whether to fetch shipping details.

The developer adds the code execution tool at `code_execution_20260120` or later and sets `"allowed_callers": ["code_execution_20260120"]` on the ticket, order and shipping tools.